A platform engineer wants a single callback to handle prompts, tool calls, tool failures and stops. So far she has guessed which kind of event arrived by checking which keys happen to exist.

The Python Agent SDK (`claude-agent-sdk`) labels each hook input, the data passed to a callback when an event fires. `PreToolUseHookInput`, `PostToolUseHookInput`, `PostToolUseFailureHookInput`, `UserPromptSubmitHookInput` and `StopHookInput` all extend `BaseHookInput`. Each adds `hook_event_name`, typed as a `Literal` that always holds the matching name: `"PreToolUse"`, `"PostToolUse"`, `"PostToolUseFailure"`, `"UserPromptSubmit"` or `"Stop"`. Branching on that field tells her which type she holds:

```python
def describe(hook_input):
    event = hook_input["hook_event_name"]
    if event == "UserPromptSubmit":
        return hook_input["prompt"]
    if event == "PostToolUseFailure":
        return hook_input["error"]
    return event
```

Shared fields such as `session_id` remain available in every branch.